**Zoom Chatbot API: base URL and OpenAPI document**

The Zoom Chatbot API uses one base URL, according to `chatbot.md`, the Chatbot reference in the rest-api skill of the partner-built Zoom plugin for Claude in Anthropic's `knowledge-work-plugins` repository. The same file names the canonical OpenAPI JSON, the machine-readable description of the API's endpoints, and points to `authentication.md` for authentication details.

```
Base URL:     https://api.zoom.us/v2
OpenAPI JSON: https://developers.zoom.us/api-hub/chatbot/methods/endpoints.json
```